**How much literature review ends up in the final document when I use the Intuition Pumps skill to pick a research problem?**

A short, structured amount. The Intuition Pumps skill in Anthropic's bio-research plugin ends with a 2-page Problem Ideation Document, and its second page includes a part called Literature Context. That part holds three things. First comes a list of 3-5 key papers that inform or relate to the work. Second is the degree of competition, rated low, medium or high. Third is the user's edge or advantage. Earlier in the workflow, the skill directs Claude to use PubMed for tasks that include determining the degree of competition.